"Customizing Claude Code" is the last of the four parts of lessons in Claude Code 101 on Claude Academy. It has five lessons, more than any other part of the course: "The CLAUDE.md file", "Subagents", "Skills", "MCP" and "Hooks". The "Hooks" lesson is the final one, and the course quiz comes directly after it.